A team runs a warranty help desk for kitchen appliances. Every request to the Claude API carries the same long product manual and a set of worked examples, followed by one customer's question. They turned on prompt caching by marking the very end of each prompt, yet no request ever reuses what an earlier one stored.

The marker is in the wrong place. Prompt caching is a prefix match on the exact bytes up to each `cache_control` breakpoint, the marker that says where the cached part ends. With the breakpoint after the customer's question, every request writes its own distinct cache entry, and none of those entries is ever read.

The fix is to move `"cache_control": {"type": "ephemeral"}` to the end of the shared portion, meaning the last block of the manual and examples. This placement holds for any large fixed preamble, whether few-shot examples, retrieved documents or instructions, when only the final question differs.